**Beta MCP tunnel archived. The only other thing possibly exposed is an Owner's account. Full compromise procedure?**

*The banner read "This is a beta tunnel".*

First confirm that nothing else was exposed, because you follow the first case that applies. If a private key, a cluster, or a host could be exposed, go to the response for a compromised MCP tunnel. Any one of those three counts as a compromise case, and that response also covers an Owner's account that could be exposed.

When none of the three applies and the Owner's account is the sole concern, the remaining work is to secure that account and check each tunnel. Both paths come on top of the archive steps for the research preview tunnel in claude.ai and complete the response.